**Q: What's the "technology platform" idea prompt in the Bio-Research plugin?**

It is Intuition Pump #6, "Create a Technology Platform," one of the idea-generating prompts in the scientific-problem-selection skill of Anthropic's Bio-Research plugin. The prompt asks whether a scientist could build a platform that enables many questions instead of answering a single one. Three examples illustrate it: antibodies for intracellular targets rather than only extracellular ones, AI that predicts the perturbations needed to reach desired cell states, and universal genome delivery vehicles. The user is then asked, "What platform would transform how your field asks questions?"